Logging the cost of a budget pause takes no extra fetch in Claude Managed Agents, because the order on the session stream is fixed. After the per-thread `session.thread_status_idle` events, the stream delivers cumulative usage and tracked list cost, and the very next event says that the session is idle at its cap. A handler can keep the snapshot and write it out one event later. The pair is `session.usage` followed by `session.status_idle` with `stop_reason: budget_reached`.